An Owner or Claude Tag admin who wants to extend one bundle of access to more of Slack can start from the bundle itself. A single channel is added by selecting **Add place**, choosing it under **Where**, and selecting **Add**; on a public channel, everyone who joins gets the bundle's access. All of **Slack** or one paired workspace is added by turning on its switch. Either edit is completed by selecting **Save changes**. These controls sit under **Where it applies**, on the bundle's page opened from the **Bundles** tab.